**Q: I live outside the United States and have never signed up for Daffy. Could I still try the Daffy MCP plugin in Claude?**

The plugin's Claude marketplace listing sets two conditions, and your situation doesn't fit them. First, Daffy MCP requires a Daffy account (daffy.org), and everything the plugin does runs through that existing account and its normal login. Second, it is available to Daffy members in the US. Daffy itself is a donor-advised fund, one account for a person's charitable giving, and the plugin is how a member checks that fund, their donations and charities from within Claude.